The content-strategy skill in Anthropic's Small Business plugin produces a 30-day brief with six parts:

1. Executive summary, 1–2 sentences long.
2. Push hard, naming the top 2–3 products with a recommended content angle such as "Case study on ROI" or "How-to video".
3. Hold steady.
4. Reposition or pause.
5. Seasonal opportunities.
6. Recommended offers.

The skill gives 200–400 words as the example length and asks for something brief and actionable rather than essay-length.